`block.type` identifies each content block in a Claude Messages API response and tells Python SDK code which attribute to read. For a response that uses thinking and tools, `"thinking"` blocks expose `block.thinking`, `"tool_use"` blocks expose `block.input`, and `"text"` blocks expose `block.text`:

```python
for block in response.content:
    match block.type:
        case "thinking" if block.thinking:
            print(f"[thinking] {block.thinking}")
        case "tool_use":
            print(f"[tool_use] {block.input['id']}")
        case "text":
            print(f"[text] {block.text}")
```

The guard on the first case prints thinking only when it is non-empty. The `id` key is the example tool's argument.